The IT help channel at Noor's school district gets dozens of posts a day. Many repeat the same printer complaint, some belong to another team, and Noor spends her mornings sorting them by hand and tallying common problems in a spreadsheet.

Request triage in Claude Tag, Claude in Slack, is built for support, ops, IT or any intake channel like hers. Claude answers the requests it can, flags duplicates, routes the rest, and rolls up themes, which replaces her tally. Triage needs no connection, so no admin has to link an outside tool to the channel first. An issue tracker is optional and is used for filing requests. Noor can mention `@Claude` on individual posts, or set the use case up to watch the channel so that she doesn't have to ask each time.